The margin waterfall in Anthropic's `unit-economics` skill (private-equity plugin, anthropics/financial-services) runs Revenue → Gross Profit → Contribution Margin → EBITDA, which is earnings before interest, taxes, depreciation and amortization. It includes fully loaded unit economics, meaning what it costs to acquire, serve and retain a customer, and gross margin by revenue stream: subscription, services and other. The skill says professional services revenue should be evaluated separately, because it is not recurring and its margins are typically lower.